**Q: I'm new to the Python Agent SDK. Some days I want Claude to just edit my files, and other days I want it to look around and come up with an approach first. Is there a setting for that?**

Yes, the permission mode covers both cases. In the Python Agent SDK, `PermissionMode` controls tool execution, and three of its values matter for you:

- `"default"` gives standard permission behavior.
- `"acceptEdits"` accepts file edits automatically.
- `"plan"` is planning mode, in which Claude explores and plans.

Set the mode through `permission_mode` in `ClaudeAgentOptions`:

```python
from claude_agent_sdk import ClaudeAgentOptions

editing = ClaudeAgentOptions(permission_mode="acceptEdits")
planning = ClaudeAgentOptions(permission_mode="plan")
```

Pick `"acceptEdits"` on the days you want edits to go through and `"plan"` when you want exploration and a plan.